**Pointing the TypeScript Agent SDK at a separate `claude` binary**

Most installs of the TypeScript Agent SDK locate Claude Code automatically, using the bundled native binary. Manual help is needed when a package manager skipped optional dependencies, which causes the error `Native CLI binary for <platform>-<arch> not found`, or when the platform falls outside the supported set. A single-file build made with `bun build --compile` hits the same error and needs an extracted binary's path. In each case the path goes in the `query()` option `pathToClaudeCodeExecutable`.

```typescript
// cliPath is the path to a claude binary
const options = { pathToClaudeCodeExecutable: cliPath };
```